**A condensed view of a Claude Code turn**

Files ending in `.cedar` or `.cedarpolicy`, the Cedar policy files, gained syntax highlighting in Claude Code 2.1.97. For reading a turn compactly, the same release offered a display of the prompt, the final response and a single-line tool summary carrying edit diffstats. Pressing `Ctrl+O` in `NO_FLICKER` mode toggles it, and its name is focus view.